`org:admin` is the OAuth scope that three Claude Admin API resources require: service accounts (`/v1/organizations/service_accounts`), federation issuers (`/v1/organizations/federation_issuers`) and federation rules (`/v1/organizations/federation_rules`). These endpoints are OAuth-only. They take an `org:admin` token in the `authorization: Bearer` header and reject API keys, including an Admin API key (`sk-ant-admin...`) that works for most other Admin API endpoints. With curl, every request also needs an `anthropic-version` header.

```bash
curl https://api.anthropic.com/v1/organizations/federation_rules \
  -H "authorization: Bearer $ANTHROPIC_AUTH_TOKEN" \
  -H "anthropic-version: 2026-10-21"
```